**New to this. I want a weekly report of Claude tokens and cost per model and per service account. Which endpoints?**

Use the Usage and Cost Analytics API, which launched in beta on October 29, 2026. It has two endpoints:

```
/v1/organizations/analytics/usage
/v1/organizations/analytics/cost
```

The first reports token usage and the second reports cost. Send the `analytics-usage-cost-2026-08-24` beta header with your requests. The API serves both Claude Console and Claude Enterprise organizations. You can filter and group results by dimensions such as model, workspace, API key, and the user or service account behind each request. For your report, group by model and by service account, then call each endpoint to get the token figures and the cost figures.